**Q: Old plant profile, newer schema in Claude for Manufacturing. What does a skill do when it reads it?**

It fills only the fields it needs and leaves the rest alone. That rule comes from the config profile contract in the Claude for Manufacturing plugin, which defines the `## Plant context` block, the plant's setup file that every skill reads by heading match. The block carries a `Profile version` number, and that number goes up only when the schema changes.

When a skill meets a profile with an older version number, the contract therefore limits what the skill may do to it. Fields the skill needs get filled in. Everything else in the profile, such as settings that only other skills read, stays exactly as the plant left it.